**From a tool request to the next API call: getting the sequence right**

Claude's Messages API response has arrived with `stop_reason` set to `"tool_use"`. Your Python code locates the requests and executes them before touching the history. The assistant reply is recorded next, the user message with the outputs after it, and the new request goes out last, overwriting `response`.

```python
tool_results = []
for block in response.content:
    if block.type == "tool_use":
        result = run_tool(block.name, block.input)
        tool_results.append({"type": "tool_result", "tool_use_id": block.id, "content": json.dumps(result)})

messages.append({"role": "assistant", "content": response.content})
messages.append({"role": "user", "content": tool_results})

response = client.messages.create(
    model="claude-opus-5-6", max_tokens=1024, tools=tools, messages=messages
)
```

Here `run_tool` is your function for executing tools. This sequence makes up one iteration of an agentic loop.